To compare how different models handle the same chore, a developer at a moving-company aggregator plans a test matrix. Each row has one model request a quote through a mover's web form, and he needs to know which model IDs from the Opus, Sonnet and Haiku families are valid rows.

The SDK browser and computer toolsets, in beta in Anthropic's Python and TypeScript SDKs, let Claude operate a browser or desktop through a developer-supplied driver. From those three families they support eight models:

- Opus: `claude-opus-5-6`, `claude-opus-5-5`, `claude-opus-5`, `claude-opus-4-8`
- Sonnet: `claude-sonnet-5-6`, `claude-sonnet-5-5`, `claude-sonnet-5`
- Haiku: `claude-haiku-5-5`

The chosen ID goes in the `model` parameter of the tool runner, the SDK helper that runs the agentic loop. `claude-opus-4-8` is the only version 4 model among the eight, and Haiku has a single entry.